**`CLAUDE_CODE_WEB_SEARCH_REFILLS_PER_HOUR`**

The environment variable `CLAUDE_CODE_WEB_SEARCH_REFILLS_PER_HOUR` sets how quickly a Claude Code session's limit on WebSearch calls refills, measured in calls per hour. Its default depends on the kind of session. An interactive terminal session refills at `100`, and a non-interactive session defaults to `0`, which turns refill off.

```bash
export CLAUDE_CODE_WEB_SEARCH_REFILLS_PER_HOUR="200"
claude
```

Use plain digits, because any other spelling is read as if the variable were unset. Claude Code v2.1.290 or later is required.